**Hi! Ruby beginner here. How can I advance Claude's tool loop one turn at a time, and how do I know when to quit?**

Build the runner with `client.beta.messages.tool_runner`, the beta helper in Anthropic's Ruby SDK that runs your tools when Claude calls them, and call `runner.next_message` inside `loop do`. Two conditions end the loop: no message comes back, or the message's `stop_reason` is something other than `:tool_use`.

```ruby
client = Anthropic::Client.new
runner = client.beta.messages.tool_runner(
  model: Anthropic::Model::CLAUDE_OPUS_5_6,
  max_tokens: 1024,
  tools: [SearchDocuments.new],
  messages: [{role: "user", content: "Search for information about the climate of San Francisco"}]
)

loop do
  message = runner.next_message
  break unless message

  puts message.content
  break if message.stop_reason != :tool_use
end
```

`SearchDocuments` is a tool class you define. Stepping this way gives you a spot to inspect or edit tool results between requests.